**Q: My scheduler can only run every few minutes, but the MCP server sends `nextPollMs: 30000`. Will my event subscription expire if I'm late?**

A poll has no server-side subscription that could expire. Under SEP-3415 (Final, created 2026-10-05), which defines the MCP Events extension, `nextPollMs` is a recommendation, and a client MAY call `events/poll` less often, for instance because of its own scheduling limits. Since polls carry no server state, slow polling has a single risk: your cursor, the stored position you send back, may fall outside the upstream system's retention window. The server reports that with `truncated: true`, which signals that events were skipped, so check that field in each response. The current MCP specification overrides the SEP wherever the protocol has changed since.